**Q: Does `/pr` in Claude Code only look at the diff? I assumed it would miss what other reviewers said and whether the build is green.**

It pulls in more than the diff. When you run `/pr [URL]`, Claude Code retrieves three things: the diff, the review comments and the CI status. After that it reads the changed files within the full context of the repository, so it isn't limited to the changed lines.

```
> /pr https://github.com/example/api/pull/4471
```

The GitHub CLI has to be authenticated for this, so run `gh auth login` once beforehand.